Noor tuned her Claude Code self-hosted runners with a short `--release-idle-session-min` so idle work frees its slot quickly. Analysts on her team complain about a side effect: they resume a session, pause to think before typing, and it's released under that short limit.

`CLAUDE_CODE_DISABLE_BOOT_IDLE_REPORT` changes which limit applies in that case:

```bash
export CLAUDE_CODE_DISABLE_BOOT_IDLE_REPORT=1
```

Set in the runner's environment, it makes the runner use the `--startup-timeout-min` limit instead of a shorter `--release-idle-session-min` limit to release a resumed session with nothing to run. One monitoring consequence matters if Noor charts runner metrics: `ready_idle_sessions` stays at `0`. The variable is unset by default and requires Claude Code v2.1.337 or later. The runner is part of self-hosted environments, which execute cloud sessions on your own hosts and are in public beta on Team and Enterprise plans.